**Review comments on a credentials pull request for a self-hosted Claude Managed Agents Compose stack**

The pull request pastes one credential into `compose.config.yaml`, adds two entries to `.env`, commits instructions to "restart the container", and touches nothing else.

**On the pasted credential:** Please remove it. `compose.config.yaml` is the server's YAML settings file, and credentials never belong there. The server reads them from environment variables or from the identity the cloud attaches to the host.

**On the first `.env` entry:** A value in `.env` isn't enough. The server container sees only the variables named in the `environment:` list of the `cma-server` service in `docker-compose.yml`. Add the name there.

This credential is also a key file, so the container needs a mount. Place the file beside `docker-compose.yml` and add a line like this to the `x-server-mounts` list:

```yaml
- ./gcp-key.json:/etc/cma-server/gcp-key.json:ro
```

The variable's value should then be `/etc/cma-server/gcp-key.json`, the in-container path after the first colon, rather than `./gcp-key.json`. The same path applies if a setting names the file instead.

**On the second `.env` entry:** This one duplicates a setting that belongs in the settings file. Drop it unless Anthropic's self-hosted documentation tells you to use the variable. If the file depends on that setting, `docker compose up` can fail and leave the server down.

**On the instructions:** A restart won't pick up `.env` changes. Use this instead:

```bash
docker compose up -d
```

**Missing note:** Upgrades replace `docker-compose.yml`. Record both the variable name and the mount line, because they must be added to the new release's file before its stack starts.